Amazon Bedrock, Amazon Bedrock (bedrock-runtime), and Claude Models on Google Cloud (Google managed) share one restriction in Claude's PDF support: the PDF has to arrive as base64-encoded data, so URL and `file_id` sources are unavailable there. Microsoft Foundry has a different condition. A `file_id` source, which is a reference to a PDF uploaded through the Files API, works on Foundry only with a Hosted on Anthropic deployment.